`type` is the discriminator field on each item in the `data` array that the Claude Compliance API endpoint List project attachments returns. It has one value per attachment kind:

- `"project_file"` marks a binary file, described by a `ProjectFile` object.
- `"project_doc"` marks a plain text document, described by a `ProjectDoc` object.

The endpoint is `GET /v1/compliance/apps/projects/{project_id}/attachments`, and both kinds can appear in its results.